**Q: I ran the Claude Cookbook note chatbot and it printed "Note saved successfully!" Where did Claude store my note? I can't find it anywhere.**

It was not stored. In the Claude Cookbook Pydantic tool use recipe (April 12, 2024, Python), `save_note` is a client-side tool, so it runs in your own code when Claude asks for it. The sample function is a dummy that only prints a message:

```python
def save_note(note: str, author: dict, priority: int = 3, is_public: bool = False) -> None:
    print("Note saved successfully!")
```

To keep notes somewhere, you have to implement this function yourself. It already receives what you need: the note text, the author as a dictionary, the priority (default 3) and the `is_public` flag (default False).